**At what point should a server stop accepting requests without signatures?**

For most Claude Enterprise organizations the answer is from the start: Inference hooks can't be enabled without a secret, and the setup flow generates it before the first connection test, so even that test is signed. The answer differs for an organization that turned the feature on before the requirement existed. Anthropic keeps sending it unsigned requests until its administrator generates the value. Its AI security server, the HTTPS service that issues verdicts, lets those through until the administrator confirms that the signing secret exists and rejects them from then on.